**Creating a doc through the Zoom Docs MCP server fails with `Upstream API returned error status code: 400 ... invalid param`. Where do I look?**

Check the values you passed as arguments. According to the Zoom plugin's zoom-mcp runbook, this error likely means that an invalid parameter value was passed through to the underlying Zoom API, which answered with a 400 status.

The fix is to correct the specific argument value at fault. The runbook's own example matches your case: `parent_id` for Docs creation on the dedicated Zoom Docs server, so that argument is a reasonable first thing to inspect.